**What triggers fast mode pricing in Claude Managed Agents?**

One setting on the agent: `model.speed`. When an agent's `model.speed` is set to `"fast"`, Claude Managed Agents sessions running that agent are charged fast mode's premium pricing. Running through Managed Agents doesn't exempt you from the premium.

If the token portion of a session's bill is higher than the model's standard per-token rates would predict, check whether the agent has `model.speed` set to `"fast"`. This describes Anthropic's own billing. Amazon Bedrock is the exception, since AWS bills sessions there and Anthropic's Claude Managed Agents rates don't apply.